**The company catalog won't take over while its source is out of reach**

Priya, a backend developer, had been installing Claude Code add-ons from a catalog she registered herself. Her company later declared its own catalog under that name. Working from a train with no route to the company's servers, she saw this:

```text
Marketplace "<name>", which managed settings declare, stands from another source and cannot be taken back while its declared source is unreachable
```

A marketplace is a catalog that Claude Code installs plugins from. This message means Claude Code hasn't replaced Priya's marketplace with the one her organization declares in managed settings, because it couldn't reach the declared source.

The fix has two steps. She restores her access to the declared source, asking her administrator what that source is if she doesn't know. Then she starts a new interactive Claude Code session, which lets Claude Code make the replacement.